The Pipe17 connector does more than let Claude read data from the Pipe17 order management system. With it, Claude can also create sales orders, update or cancel orders, and record fulfillments. According to the connector's Claude marketplace listing, a cancellation starts with a summary of what will change, and Claude asks the user to confirm before going ahead.